`runner.next_message` in the Ruby SDK's beta tool runner for the Claude API advances the agentic loop by one turn. The assistant message and tool result are already in `runner.params[:messages]` when it returns. Between steps, `feed_messages` adds follow-ups (as a splat, not an array), `runner.params.update` changes parameters in place, and `run_until_finished` completes the loop. `GetWeather` below is your own tool class.

```ruby
runner = client.beta.messages.tool_runner(
  model: Anthropic::Model::CLAUDE_OPUS_5_6,
  max_tokens: 1024,
  max_iterations: 10,
  tools: [GetWeather.new],
  messages: [{role: "user", content: "What's the weather in San Francisco?"}]
)
message = runner.next_message
runner.feed_messages({role: "user", content: "Also check Boston."})
runner.params.update(max_tokens: 2048)
runner.run_until_finished
```